# Troubleshooting: A Claude Cowork User Is Missing a Capability

This entry is for administrators of Claude Cowork, the Claude product for delegating multi-step work, in an enterprise organization.

**"Claude won't search the web, though we reviewed network egress."**
Network egress controls what Cowork can reach when it runs code, and it has no authority over web search. Web search, which covers both Chat and Cowork, is switched on or off by Owners in Organization settings > Capabilities. A user on a custom role also needs a role that grants web search.

**"We assigned a custom role to the group, and nothing changed for one member."**
Custom roles, which are assigned to groups to control access to Claude Cowork, Claude Code, and other product surfaces, affect only users whose role is set to Custom. Check the member's role first.

**"I can't submit my skill to the organization's library."**
Search Organization settings for "Publishing". When the value is "Off", users cannot submit skills or plugins, although owners can still add them directly.

**"I submitted a plugin, and it hasn't appeared."**
Under "Requires review", a submission waits under Requests until it is approved by an owner or by someone whose role has Libraries set to "Can manage". Only "Open" lets submissions publish without review. On Enterprise plans where nobody has chosen a value, a default applies, and it is not the same in every organization, so read the current value.

**"I can't share a skill with my group."**
Two org-level switches sit on the same page as Publishing: Skill sharing and Share with groups (off by default). Where the organization uses custom roles, those roles decide who can share.